**My Claude Managed Agents toolset defaults to `auto`, so surely even a call to a disabled tool gets evaluated and might come to me for approval?**

No. The permission policy never comes into play for a tool that is not enabled in the session. When the agent names such a tool, the server denies the call outright and evaluates no policy, so the `auto` default makes no difference and nothing pauses for you. The tool-use event shows `evaluated_permission: "deny"` and has no `evaluation` object, which also means that it has no `reason_code`. Sending a `user.tool_confirmation` will not rescue the call, because confirmations for events whose `evaluated_permission` is not `"ask"` are rejected with a 400. If the agent needs that tool, enable it in the toolset's configuration.